**Legal attestations recorded with MCP tool permission changes**

A change to an MCP tool's permission restriction can come with a legal attestation such as "safe_for_phi", and Anthropic's Compliance API stores whatever was given with that particular request. A request that included nothing produces an empty list. An empty list does not show that the server lacks an attestation, because a server that already has one is not asked a second time. These values sit in the `attestations` array of the `mcp_tool_policy_updated` activity in the `GET /v1/compliance/activities` feed.